Claude in Chrome session transcripts were added to the Compliance API's local session endpoints on September 18, 2026. The addition was a beta for Claude Enterprise organizations. These sessions carry the `product_surface` value `claude_in_chrome`. An organization retrieves them with the Compliance Access Key it already has, using the `read:compliance_user_data` scope.